**Q: I recall that the claude-for-legal claim-chart templates list Virginia as a place where the plaintiff's own negligence bars recovery completely. Is that so?**

It is. The claim-chart skill's element templates in Anthropic's claude-for-legal repository name Alabama, Maryland, North Carolina, Virginia and D.C. as pure contributory negligence jurisdictions, where the defense is a complete bar. The other regimes they identify are pure comparative and modified comparative, the latter with a 50% or 51% bar. The jurisdiction's regime determines the defense's effect.

The templates treat comparative fault / contributory negligence as jurisdiction-dependent, with these baseline elements: the plaintiff's own negligent conduct, proximate cause of the plaintiff's own injury, and, in comparative regimes, apportionment of fault.